A freelance translator opened Claude in her browser one morning, looked for the sidebar row she had always clicked to find her artifacts, and saw a different name in its place. She wondered whether she had changed a setting by accident.

She had not. On December 14, 2026, the Claude changelog announced that Your library was available. With that change, the Artifacts row in the Claude sidebar became Your library, which keeps chats and artifacts together. The change applied to the Free, Pro, Max, and Ultra plans, on the web and Claude Desktop. The translator is on the Pro plan and was working on the web, so both conditions were met and her sidebar showed the new row. Opening Your library takes her to her artifacts and also to her older chats.